**Can I change product-legal settings just by asking in plain English?**

Yes. In the product-legal plugin from Anthropic's claude-for-legal repository, the `cold-start-interview` skill ends with a note telling users they can always request a change in ordinary words. It gives two sample phrasings: "update my playbook to prefer X" and "change my escalation threshold to Y." The note says the relevant skill will then write the change. What gets changed is the practice profile, the configuration that the setup interview produces for your product counsel practice and that includes your risk calibration and escalation settings. With this route you state the preference, and the skill does the writing for you.